`isAgentMcpToolUse()` needs its own branch beside `isAgentToolUse()` in a Java loop over a Claude Managed Agents session stream. Both event kinds can carry the evaluated permission `ASK`, meaning the call is paused, and every paused call needs a confirmation. In this Anthropic Java SDK (beta API) example, `confirm` sends the confirmation event and `approve` returns the decision; both are application code.

```java
var ask = Optional.of(BetaManagedAgentsAgentEvaluatedPermission.ASK);

if (event.isAgentToolUse()) {
    var call = event.asAgentToolUse();
    System.out.println("\n[Using tool: " + call.name() + "]");
    if (call.evaluatedPermission().equals(ask)) confirm.accept(call.id(), approve(event));
} else if (event.isAgentMcpToolUse()) {
    var call = event.asAgentMcpToolUse();
    if (call.evaluatedPermission().equals(ask)) confirm.accept(call.id(), approve(event));
}
```